# Engineering log: speeding up a feedback summarizer with Claude Haiku 5.5 (Python SDK)

**Monday.** I wrote the summarization prompt for our bike-rental reviews and deliberately ignored speed. The recommended sequence on the Claude API is to engineer a prompt that works well without model or prompt constraints, and to try latency reduction afterward. Reducing latency (the time to process a prompt and generate output) too early might hide what top performance looks like.

**Tuesday.** The summaries are good, so I saved a batch as my quality reference. The first lever I will try is the model. Choosing it is among the most direct ways to cut latency, since Anthropic's models differ in capabilities and performance characteristics. The choice has to weigh what this job requires in both speed and output quality.

**Wednesday.** Store staff wait on these summaries, so the job is speed-critical. Claude Haiku 5.5 (`claude-haiku-5-5`) offers the fastest response times while keeping high intelligence. Its main control for speed and cost is effort, set inside `output_config`. The `low` level is the cheapest and fastest.

```python
import anthropic

client = anthropic.Anthropic()

message = client.messages.create(
    model="claude-haiku-5-5",
    max_tokens=1024,
    output_config={"effort": "low"},
    messages=[
        {
            "role": "user",
            "content": "Summarize this customer feedback in 2 sentences: [feedback text]",
        }
    ],
)
print(next(block.text for block in message.content if block.type == "text"))
```

The `[feedback text]` placeholder is where each review goes, and the last line prints the first text block of the response.

**Thursday.** A colleague wanted to shrink `max_tokens`, the hard limit on generated length, because two sentences are short. I kept 1024. Even at `low` effort, a Claude Haiku 5.5 request should leave room in `max_tokens` for thinking. Tomorrow I compare the new summaries against Tuesday's reference batch.